**Q: Cloud session. Allow rule is in place. Claude still says the network blocks the domain. What's missing?**

The cloud environment's network access is what's missing. In a Claude Code cloud session, a permission rule such as `WebFetch(domain:example.com)` in your `allow` list approves the call to WebFetch, the tool that looks things up on web pages. That approval isn't enough when the network blocks the domain.

Keep the allow rule, and also add the domain to the network access of the cloud environment that the session runs in. The sign of this problem is Claude reporting, in a cloud session, that it couldn't fetch the page because the network blocks the domain.